**When an idle notice never shows up**

You asked Claude to tell you when another Claude Code session on your machine goes idle, both sessions are on v2.1.236 or later, and no notice ever came. One explanation lies in how each session treats incoming traffic. The watched session may have discarded the request with no record and no reply, leaving the subscription to lapse after 12 hours, or the asking session may not have subscribed at all. Both outcomes result from the inbound control `refuse`, the first when the watched session has it and the second when the asking session does.